A contributor adds a new check to the Anthropic SDK for Java and finds it flags older code that nobody can clean up this week. She opens an XML file listing known problems and considers typing the new ones in herself.

That file is part of the detekt baseline, `config/detekt/baseline-*.xml`, in the anthropics/anthropic-sdk-java repository. The baseline is the right place for her case, since it is for pre-existing violations to be fixed later. Typing entries in is the wrong method, though, because the baseline is regenerated rather than edited by hand. She runs this script instead:

```bash
./scripts/detekt-baseline
```

Since she is adding a rule to `anthropic-java-detekt-rules`, she then commits the updated baselines. A finding that should stay exempt permanently and on purpose belongs elsewhere, in `@Suppress("RuleId")` at the declaration.